# Denying recursive deletes with PowerShell

Two patterns trigger a denial in the Windows example hook for Claude Code: `rm -rf`, and `Remove-Item` followed by `-Recurse`. After `[Console]::In.ReadToEnd() | ConvertFrom-Json -ErrorAction Stop` has filled `$callInput` with the `PreToolUse` input, a single match expression covers both:

```powershell
$command = $callInput.tool_input.command

if ($command -match 'rm -rf|Remove-Item.*-Recurse') {
  @{
    hookSpecificOutput = @{
      hookEventName = "PreToolUse"
      permissionDecision = "deny"
      permissionDecisionReason = "Destructive command blocked by hook"
    }
  } | ConvertTo-Json
} else {
  exit 0  # no decision; normal permission flow applies
}
```

Commands that fit neither pattern pass to the normal permission flow undecided. The script containing this logic is saved as `.claude/hooks/block-rm.ps1`.